**Q: I'm new to this. I started a Ralph loop in Claude Code and then spotted a mistake in my task description. How do I stop it?**

Use the Ralph Loop plugin's `/cancel-ralph` command, which cancels the active Ralph loop:

```bash
/cancel-ralph
```

The usage shown in the plugin's README is just the command, with no arguments. A Ralph loop, started with `/ralph-loop`, keeps going because a Stop hook blocks Claude's normal session exit and feeds the same prompt back each time. Since the prompt never changes between iterations, a mistake in it would be repeated on every pass. `/cancel-ralph` is the plugin's command for ending that active loop.